**Do I have to upload something before Claude can make a file for me? I usually have an idea and no data yet.**

Uploading is optional. Claude's file creation feature, which Anthropic announced on September 9, 2025, produces actual files from your instructions in several situations: working from data you upload, researching information, or building from scratch. If all you have is an idea, you can describe what you need and Claude will create the file, such as a spreadsheet, document, slide deck or PDF, from that description.